The `bedrock` package of the Anthropic Go SDK, imported from `github.com/anthropics/anthropic-sdk-go/bedrock`, supplies two helpers for calling Claude on Amazon Bedrock with a bearer token instead of AWS credentials. `NewStaticBearerTokenProvider` wraps the token, and `WithConfig` hands an `aws.Config` (from `github.com/aws/aws-sdk-go-v2/aws`) to the client:

```go
cfg := aws.Config{
	Region:                  "us-west-2",
	BearerAuthTokenProvider: bedrock.NewStaticBearerTokenProvider("your-bearer-token"),
}
client := anthropic.NewClient(
	bedrock.WithConfig(cfg),
)
```

To call Claude models numbered 4.6 or lower, pin the last major SDK version before API version `2026-10-21`.